Access Transparency rules change in exactly one place for a company that offers Enterprise Frontier Safeguards (EFS, in beta) to its customers: the organization that carries the customers' traffic. This holds on Claude Platform, Claude Models on Google Cloud (Anthropic managed) and Claude Platform on AWS. Access Transparency is the record of Anthropic personnel access to covered data. To learn which of your organizations and workspaces have it, ask your Anthropic account team.